Taking engineering work from ticket to production, with autonomous agents doing the work and people remaining in the loop, is the stated purpose of one entry in the Claude Marketplace on claude.com. The entry calls this arrangement a software factory, and its category label is "Software factory platform". It is also marked "Powered by Claude". The product behind that entry is Cosmos by Harness.